**`agent()` failure inside `parallel()`, `pipeline()`, or a direct await**

An `agent()` call in a Claude Code dynamic workflow, a JavaScript script that orchestrates subagents, fails once the agent's restarts run out after repeated stalls. What follows depends on how the script called it. Inside `parallel()` or `pipeline()`, the run carries on with `null` in place of that agent's result. Awaited directly, the call ends the run with the error. To try again, ask Claude to relaunch the workflow.